An independent Claude Code subagent (a separate Claude instance with its own context window) can verify, before code is committed, that an implementation isn't overfitting to tests or missing edge cases. Anthropic's guide says this catches issues that familiarity with the code might obscure. The guide also recommends subagents for pipeline workflows with sequential stages and clear handoffs, such as design, then implement, then test, so that each subagent concentrates on its phase without noise from other stages.